# Questions about revoking a Claude Tag AWS role's sessions

Claude Tag calls AWS with temporary credentials that it obtains by signing in to a connected IAM role. These questions arise when that access has to end before the credentials expire.

**I used Revoke active sessions in IAM, yet Claude still has access. Why?**
Revocation alone leaves the sign-in path open, so Claude signs in again and receives new credentials. New sign-ins must be stopped first.

**How are new sign-ins stopped?**
Either change the role's trust policy to reject Claude's tokens, or remove the connection by clicking **Remove** in the role's row of the **Cloud roles** table and then **Remove role**. Allow about a minute for the change to take effect before choosing **Revoke active sessions**.

**How can I tell whether Claude got back in?**
Check CloudTrail after a few minutes, in US East (N. Virginia) or a multi-region trail. A successful `AssumeRoleWithWebIdentity` event on the role that is later than your revocation shows that a sign-in went through. In that case, make sure that sign-ins are blocked and revoke once more.

**Do other roles need attention?**
They do when two conditions hold together: the connected role can assume other roles, and the AWS hosts allowed for the connection included a Security Token Service (STS) host, whether listed directly or covered by `*.amazonaws.com`. Revoke those other roles' sessions too.

**Will anyone else notice?**
Everyone who uses a role is affected when its sessions are revoked, and this applies to each additional role that you revoke.